**Counting open projects by subtraction**

A garden-centre chain's adoption dashboard estimates live Claude projects as creations minus deletions. The number drifts high, and several projects it counts as live return 404 from the Compliance API.

The Activity Feed, which holds the API's activity records, is the right place to reconcile a project 404. It keeps exposing a project's lifecycle events, such as `claude_project_created` and `claude_project_deleted`, after the project itself is gone. A deletion event that names the project explains the error.

The subtraction breaks on one exception: when the organization's retention policy deletes a project, the feed records no `claude_project_deleted` activity. A project with a 404 and no deletion event may therefore have been removed by retention. It may also still exist, because the API doesn't return every project in the new projects experience. The dashboard should show such projects as unresolved.